**Photos and drawings compared as evidence for a quote**

The proposal-builder skill in Anthropic's Small Business plugin accepts both job-site photos and plan sheets as information about a job, and it gives Claude separate rules for each.

| | Photos | Drawings and plan sheets |
|---|---|---|
| What they supply | Make and model from a nameplate, visible condition and age, access constraints, obvious obstructions, approximate layout, what is already installed | Revision, date, scale and issue status from the title block; quantities from schedules and legends; scope boundaries |
| Quantity rule | Never derive one unless something of known size is in frame | Take it from schedules and legends, not by measuring the drawing |
| What Claude discloses | What each photo contributed and what it left open | Any count made because a schedule was absent, stated as an assumption |
| Failure the skill warns about | Square footage estimated from a photo | Quoting against a superseded revision |

Photos have firm limits. According to the skill, they cannot establish dimensions without a reference object, what lies behind or above anything, the condition of concealed components, code compliance, or capacity. It describes photo-estimated square footage as the single most common way a job goes underwater.

Drawings carry a different risk. Claude is told to read the title block before anything else and to check whether the sheet is issued for construction or preliminary, since a quote against a superseded revision is a quote against the wrong job. Items marked "by others" or "NIC" show where the scope ends, and Claude copies them verbatim into the part of the proposal that lists what is not included.